**Q: We want to email customers "you're approved for EFS" the moment it happens. The plan was for an admin to watch for an Approved badge in the Claude Console. Will that work?**

That badge never appears. For a user profile marked for Enterprise Frontier Safeguards (EFS), the Claude Console displays **Pending** or **Rejected** and shows nothing at all for an approval.

Take the signal from the API instead. `GET /v1/user_profiles/{id}` returns the profile, and the decision is under `programs.efs`. With the Python SDK:

```python
client = anthropic.Anthropic()

profile = client.user_profiles.retrieve(profile_id)

print(profile.programs)
```

A `programs.efs.status` of `active` means approved. Onboarding continues only once the `storage` and `human_review_exemption` features are also `active`, so check those before telling the customer to start.